**Q: Surely splitting a markdown report into its sections needs some heavy parsing library?**

A single regular expression is enough when the document uses `##` headers. The Claude Academy course "Claude with Amazon Bedrock" does section-based chunking for RAG (Retrieval Augmented Generation) with this Python function:

```python
import re

def chunk_by_section(document_text):
    pattern = r"\n## "
    return re.split(pattern, document_text)
```

The pattern `r"\n## "` matches a newline followed by two hash marks and a space, and `re.split` cuts the document at each match and returns the list of pieces. This is a form of structure-based chunking, so it depends on the document's formatting. It won't work reliably with plain text files or inconsistently formatted documents.